**The cases-for-reps trade in hill-climbing evals**

The cases-for-reps trade is the reason the number of inputs and the number of repetitions per input are planned as one budget. It applies to an eval that will be used for hill-climbing, meaning iterative improvement of a Claude-powered app. Two routes lead to the same resolution, the ability to tell a real change from noise: fifty-plus inputs with a random held-out slice, or a smaller set of inputs with each one repeated more times. Pass-rate noise is about `1/sqrt(n·reps)` for `n` cases and `reps` repetitions, so raising either one lowers it.